A nightly cleanup job for a chess-coaching app removes expired one-turn hints from saved conversations with Claude Fable 5.2, on the theory that dead text wastes tokens. The hints look like this:

```json
{"role": "system", "clear_at": "next_user_message", "content": "Explain this move without naming the best reply."}
```

These are turn-scoped system messages on the Claude API (beta `mid-conversation-system-clear-at-2026-08-21`). Once the next user message clears one, it renders nothing and costs no input tokens, so the job saves nothing.

It does cause damage. Under preserved thinking, each `thinking` block is checked against a record of the conversation that produced it, and a cleared message is still part of that record. Deleting one is an edit, which loses the reasoning after it or fails the request. The app should drop the cleanup job and replay each earlier copy in its place, byte for byte.